Seeing a Claude-powered app call a tool more often does not establish that its final answers improved; the link is only assumed. An eval for iterative tuning should therefore target the result that the developer actually cares about. If measuring that result each round is too expensive, a stand-in behavior may be scored, provided this is declared at the start and the best version gets one final run on the real eval. `/claude-api hillclimb` calls such a stand-in a behavioral proxy.